**Q: I'm curious about style. Where does the excel-demo xlsx skill want explanations to go: in the Python that Claude writes, or in the spreadsheet itself?**

In the spreadsheet. The code style guidelines of the xlsx skill, found in the excel-demo of anthropics/claude-agent-sdk-demos, tell Claude to write minimal, concise Python for Excel operations. That means no unnecessary comments, no verbose variable names, no redundant operations and no unneeded print statements.

The Excel files get the documentation. The skill asks Claude to add comments to cells that contain complex formulas or important assumptions, to document the data sources for hardcoded values, and to include notes for key calculations and model sections.